**Q: What's the very first thing the deposition-prep workflow works out about a witness?**

Step 1 asks who the witness is. In the deposition-prep skill of Anthropic's claude-for-legal litigation-legal plugin, Claude begins with the person's name, role and relationship to the case. It then identifies why the witness is being deposed, meaning what your side needs from this person.

That reason is tied to the case theory. The skill uses the term "pivot fact" for the fact the case turns on, and if this witness can establish the pivot fact, it becomes the centerpiece of the deposition outline.